`tls handshake failed` means different things depending on how often the proxy of a Claude Enterprise MCP tunnel writes it. One occurrence while the connection is being re-established is expected. An occurrence for each request means that Anthropic rejects the proxy's certificate. In that second case, check for an inactive certificate authority (CA), an underscore in the route name, an expired server certificate, or a certificate of your own that misses a requirement. Research preview tunnels need release 3.0.0 or later for these steps.